**I turned on Access Transparency half an hour ago. Is it already logging, and will events show up live?**

It may not be logging yet, and events aren't live. Access Transparency is a record of access to your data by Anthropic personnel, for everything the feature covers, and you read it through the Compliance API. Two delays apply. Recording begins within 2 hours after Access Transparency turns on. Each event then reaches your Activity Feed within 2 business days of the access it describes, so an empty feed doesn't rule out a very recent access. If you're setting up Enterprise Frontier Safeguards (EFS, in beta) on Claude Platform, also note that Access Transparency has no record for data held in customer-owned storage.